**Continuing a previously spawned agent in Claude Code**

Passing `resume` to the Agent tool ceased to work on March 17, 2026, when Claude Code 2.1.77 dropped that parameter. Picking up an agent that was spawned earlier moved to a message addressed to that agent. If the agent had stopped, the message no longer produced an error, and the agent was resumed automatically in the background. The tool for this is `SendMessage`, where `agentId` identifies the agent:

```
SendMessage({to: agentId})
```